**Q: Claude made me a spreadsheet of confirmed sessions, which is great, but I think in calendar blocks. Is there a way to get these onto my calendar without entering every single one?**

Yes, provided Google Calendar is connected to Claude. With that connection in place, Claude can create calendar events from your event tracker and add them directly to your Google calendar. Continue the same conversation and say which fields to use. A request like this works:

```
Create calendar events for each confirmed speaker session on [conference dates].
Extract the speaker name, session title, and duration from the tracker and
create a basic schedule into my calendar so I can start visualizing logistics.
```

Replace the bracketed part with your real dates.